# Incident review: three bugs in a chat front end

A team shipped a chat interface on Claude Managed Agents (beta) and fixed three defects in the first week. Each came from misreading an event type.

**Empty "reasoning" panels.** The interface opened a panel for every `agent.thinking` event and looked for text to fill it. That event holds no thinking content. It only signals that the agent is making forward progress through extended thinking. The panel became an activity indicator, and displayed text now comes from `agent.message`, the event that carries the agent's response content blocks. The same change added a small notice for `agent.thread_context_compacted`, which reports that the conversation history was compacted to fit the context window.

**A 400 error on "quote and reply".** This feature copied the agent's blocks into a new `user.message`, the event for a user message with text, image, or document content. One copied block was this:

```json
{"type": "redacted"}
```

A redacted block stands in for content that Anthropic model policy withheld, and it has no other fields. Only content emitted by the platform may contain one, so the API answered the user event with a 400 error. The feature now drops such blocks before sending.

**A misleading Stop button.** The button sent `user.interrupt` and then displayed "All work cancelled". The event stops the agent while it runs, but it ends no workflow run. The label now reads "Agent stopped".

A planned "set a goal" form was reviewed too. It will send `user.define_outcome`, which defines an outcome for the agent to work toward.